# Troubleshooting: problems after adding an authentication library or PAR to Sign in with Claude

These entries apply to Sign in with Claude, which is in beta.

**The callback is accepted without `state`, `iss` or signature checks.**
Look at whether you substituted your own token request for the library's. Doing so can make a library bypass the Step 2 callback checks (`state` and `iss`) and the Step 4 validation of the ID token, signature included. NextAuth.js v4 is a known case. The fix is to run those checks in your own code.

**A user ended up in another person's account.**
One possible cause is linking by email with a loose match. Allow a library to link by address only if it follows all the account-linking rules. For the comparison, fold only A to Z to lowercase on both sides, then demand whole-address equality. Stripping dots or dropping a `+` suffix breaks the rule.

**The callback handler can't find the values it needs after a switch to PAR.**
A pushed authorization request (PAR) sends the authorization values from your back end to `auth.claude.com`, but you still need your own copy. Steps 2 to 4 use the `state`, `nonce` and code verifier that you stored. On each click, generate a new set and save it in the user's session with the returned `request_uri`. In Python with `authlib`:

```python
import secrets
from authlib.oauth2.rfc7636 import create_s256_code_challenge

state = secrets.token_urlsafe(32)
nonce = secrets.token_urlsafe(32)
code_verifier = secrets.token_urlsafe(64)
code_challenge = create_s256_code_challenge(code_verifier)
```